**What's the biggest tool call or tool result I can pull from a remote session transcript, and how do I ask for it?**

About 1 MiB for each string, which is the server maximum. The Compliance API's remote session messages endpoint (Claude Enterprise) has two caps, `tool_use_input_max_bytes` and `tool_result_max_bytes`, and each defaults to 10,000 bytes. Set them to `-1` for the maximum:

```bash
curl --fail-with-body -sS -G \
  "https://api.anthropic.com/v1/compliance/apps/sessions/remote/cse_01WpQrStUvXyZaBcDeFgHjK6/messages" \
  -H "x-api-key: $ANTHROPIC_COMPLIANCE_ACCESS_KEY" \
  -H "anthropic-version: 2026-10-21" \
  --data-urlencode "tool_use_input_max_bytes=-1" \
  --data-urlencode "tool_result_max_bytes=-1"
```

Since `-1` is still a ceiling, keep checking blocks for `"truncated": true`, the flag set on any block that either cap cuts off. Avoid `0`, which returns 400 Bad Request.